**Self-test: which Claude Code release introduced it?**

Read each situation, name the option and the release, then compare with the answer.

**1.** Cloning a `github` plugin marketplace pulls Git LFS files that nobody on the team needs.

*Answer:* The `skipLfs` option, added in Claude Code 2.1.153 on May 28, 2026. It applied to `github` and `git` marketplace sources, and it skipped LFS downloads on update as well as on clone.

**2.** A cleanup script has to remove a plugin marketplace at the `local` scope.

*Answer:* `claude plugin marketplace remove` with `--scope local`. The command started accepting `--scope user|project|local` in 2.1.152 on May 27, 2026, which brought it in line with `marketplace add`, `install` and `uninstall`.

**3.** An enterprise admin uses `managed-mcp.json` and also wants the claude.ai cloud MCP connectors to load.

*Answer:* The managed setting `allowAllClaudeAiMcps`, an enterprise addition in 2.1.149 on May 22, 2026. It loaded those connectors alongside `managed-mcp.json`.

**4.** An onboarding guide tells new hires to give opt-in consent before using auto mode. From which release was that step out of date?

*Answer:* From 2.1.152 on May 27, 2026, when auto mode stopped requiring opt-in consent. The guide should treat Bedrock, Vertex and Foundry separately: auto mode reached those platforms in 2.1.158 on May 30, 2026, for Opus 4.7 and Opus 4.8, and users there opted in by setting `CLAUDE_CODE_ENABLE_AUTO_MODE=1`.